Repeated forms take seconds instead of minutes when personal or business details are saved once as a profile and then listed, loaded and applied, according to the Claude marketplace listing for PDF Tools. The matching tools are `save_profile`, `list_profiles`, `load_profile` and `fill_with_profile`. The forms that PDF Tools can complete range from W-9s and 1099s to rental applications, waivers and any other fillable PDF.